**Estimating disk space before downloading attachments**

Before copying a team's chat attachments to a new drive, Lucía wants to know roughly how much room they need. Her script adds up the sizes and crashes on an old conversation with an error about a missing number.

She is using the right tool. The Claude Compliance API's Get chat messages endpoint (`GET /v1/compliance/apps/chats/{claude_chat_id}/messages`) lists user uploads in each message's `files` array, and each file's `size_bytes` is the size in bytes of its preferred downloadable variant, if known. The value is null for older files uploaded before size was recorded, and `files` itself can be null. This Python snippet, run on the parsed response `chat`, handles both cases:

```python
total, unknown = 0, 0
for message in chat["chat_messages"]:
    for f in message.get("files") or []:
        if f["size_bytes"] is None:
            unknown += 1
        else:
            total += f["size_bytes"]
```

Lucía reports `total` together with the count of files of unknown size.